**A colleague told me the MCP Registry already uses AI to catch spam and has a community reporting feature. True?**

Your colleague is describing ideas, not current features. AI-based spam detection, community reporting capabilities and stricter rate limiting are future spam prevention measures under consideration for the MCP Registry, the official metadata repository for publicly accessible Model Context Protocol (MCP) servers, which is in preview. The mechanisms it actually uses are three: publishers must verify ownership of their namespace through GitHub, DNS or HTTP challenges; free-form fields have strict character limits and regex validation; and registry maintainers can manually remove spam or malicious servers, with the Moderation Policy detailing what content is removed.